**Test plan: verifying budget handling in a Claude Managed Agents integration**

*Scope.* A Python service that creates capped sessions on Claude Managed Agents (beta, header `managed-agents-2026-04-01`). A budget is a hard ceiling on what one session can spend. On Amazon Bedrock, most session samples need changes before use.

*Fixture.*

```python
session = client.beta.sessions.create(
    agent=agent.id,
    environment_id=environment.id,
    budget={
        "type": "limit",
        "max_list_cost": {"amount": "125", "currency": "USD"},
    },
)
```

**Case 1: the cap is echoed.** Read `session.budget.max_list_cost.amount` and expect `125`. The unit is US cents, so this session is limited to $1.25.

**Case 2: fixed fields stay fixed.** The service's request builder should always emit `limit` as the `type`, because no other value exists, and `USD` as the `currency`, the only one currently supported.

**Case 3: reports use the right measure.** Any comparison against the cap must use list cost. The platform prices all of the session's consumption at public list rates, and that running total is what it holds against `max_list_cost`.

**Case 4: slight overshoot passes.** Do not assert that the final list cost is at most $1.25. Enforcement takes place between model requests, so the request that crosses the cap runs to completion and the total can finish a fraction above it.

**Case 5: no late attachment.** Confirm that every code path needing a cap passes `budget` in the create call. The service must never create an uncapped session intending to add a budget afterward, since creation is the only opportunity. Changing or removing an existing budget later is permitted.